**I run Claude Code for our whole company. How do I tell if anyone uses the plugin we rolled out, without polling every developer?**

As the person who administers Claude Code for the organization, you have two sources: OpenTelemetry events and the Analytics API. They count plugin installs and skill activations across every machine, so you can check whether the plugin is used without asking people one by one.

This view depends on your admin role. Claude Code records plugin usage on the machine of each person who installed the plugin and doesn't report it back to the author. A plugin author who doesn't administer the organization has to ask teammates to check their own Claude Code, or else has no usage signal from Claude Code.